**We suspect that plenty of our endpoints are dead, but nobody wants to trace them all by hand. Could an AI model do the legwork?**

Anthropic lists this as a place where AI can help directly. Its guidance "Preparing your security program for AI-accelerated offense" calls the task pruning stale code and systems, and observes that identifying unused code is tedious work of the kind AI models are good at. The model needs read access to two things: the codebase and the traffic logs. With those, it can list the endpoints that have no callers and have not received traffic, and then explain what removing each one would affect.